**`tool_use`, `server_tool_use` and `mcp_tool_use` before a continuation**

These tool call blocks need attention before a `user` message asks Claude to continue a Resumable Messages turn (Claude Platform beta) that has no usable token.

- Each `tool_use` block gets a `tool_result`, placed at the start of the `user` message. Skipped calls are the exception.
- Each `server_tool_use` or `mcp_tool_use` block that has no result and isn't skipped is removed.

If the turn ended in a refusal, don't run the calls. Send error results for them.